**Q: Saw `sdk_mcp_manifests` in the init message's capabilities. What does it mean?**

It tells you that the Claude Code CLI accepts `sdkMcpServerManifests` on the `initialize` control request. Those manifests are MCP handshake results captured from your application's SDK MCP servers, the MCP servers that run in-process with your app.

The value comes from the `capabilities` array on `SDKSystemMessage`, the system initialization message in the TypeScript Agent SDK. That array names the protocol behaviors the CLI implements, and Claude Code advertises `sdk_mcp_manifests` there in v2.1.286 or later. If your code depends on this behavior, test for the string. If it doesn't, you can ignore the value, since `capabilities` is an open set.